`managed-agents-2026-04-01` is the beta header that Claude Managed Agents requires. The session viewer, which lets you inspect a session's activity in the Claude Console, shares that beta status on every model. It is always on for Managed Agents, and this holds on both supported platforms: the Claude API and Claude Platform on AWS.